# The environment a session wrapper must hand to Claude Code

Self-hosted environments, in public beta on Team and Enterprise plans, run Claude Code cloud sessions on your own infrastructure through a runner process. A wrapper script is an executable that the runner starts in place of the Claude Code binary. The Claude Code process that the wrapper then launches is called the child.

The wrapper inherits the whole managed environment meant for the child, including any environment variables that the server provides. Ending the script with `exec` propagates all of it with no extra work:

```bash
exec "$CLAUDE_RUNNER_CLAUDE_BIN" "$@"
```

A wrapper that spawns the child by some other route has to forward the full environment itself. When a wrapper rebuilds the child's environment, the variables it must carry over include these:

| Variable | Purpose | Version |
| :- | :- | :- |
| `CLAUDE_RUNNER_ALIVE_EVERY_MS` | How often, in milliseconds, the child reports that it's alive when a turn starts before the child initializes | v2.1.309 or later on runner and child |
| `CLAUDE_RUNNER_REPORT_READY_IDLE` | Set to `1` so the child reports when the session has loaded with nothing to run | v2.1.337 or later on runner and child |
| `SESSION_INGRESS_URL`, `CLAUDE_RUNNER_API_BASE_URL` | The Anthropic API address for session-scoped calls | Wrappers receive the second from runners on v2.1.339 or later |
| `CLAUDE_CODE_RUNNER_FORWARDER_ORIGIN` | When set, the address of the runner's proxy-authorization listener | v2.1.339 or later on runner and child |

Two of these have recognizable failure signs. Without `CLAUDE_RUNNER_ALIVE_EVERY_MS`, the runner can release the session during such a turn and log `no child output for <n> — releasing`. Without `CLAUDE_RUNNER_REPORT_READY_IDLE`, the `ready_idle_sessions` metric stays at `0`.